**Can someone walk through a concrete case? Which thinking blocks survive which kind of change on Claude Sonnet 5.5?**

Picture a conversation with messages 1 to 3, each followed by a thinking block. Claude Sonnet 5.5 has preserved thinking, so the prefix check compares everything that precedes each block you send back.

- Append message 4 and touch nothing else: thinking 1, 2 and 3 all stay valid.
- Rewrite turn 2's message: thinking 1 stays valid, while thinking 2 and 3 become invalid.
- Change `system` or `tools`: thinking 1, 2 and 3 all become invalid, because both come before every block.

In all three versions, thinking 4, which Claude produces after message 4, is valid.